**Q: How quickly does disk come back after I clean up sessions? Archive vs. delete, Docker Compose, self-hosted Claude Managed Agents.**

Each session's files live on its own `/workspace` volume, and the Docker Compose stack removes that volume with everything in it. An archived session's volume goes within about 1 hour. A deleted session's volume goes within about 2 hours.

A session that ended by a failure follows a different rule: its volume is removed 7 days after its last turn, and archiving it doesn't speed that up.

Get any files you need out before archiving or deleting. If the session wrote to memory stores, archive it before you delete it, because deleting loses changes that the sandbox hasn't saved.